Putting a custom tool in a process that is unreachable from the sandbox keeps sandbox code, such as `bash` commands run by the agent, from touching the tool's code and credentials directly. In self-hosted Claude Managed Agents (beta) this placement matters because permission policies govern the model's tool calls and do not restrain code sharing the worker's host. Use it for every custom tool that needs the `always_ask` or `auto` policy.